**Writing a test plan for our Claude API streaming feature. Which failure scenarios belong on it?**

List three.

1. **Failure before the stream starts.** You get the same errors as a non-streaming call, caught by error code, HTTP status or connection failure.
2. **An error event after the stream starts.** The API has already returned 200, so identify the error by `error.type` or its error code value. The SDK doesn't retry the request.
3. **A dropped connection partway through.** No error event is delivered, and your connection-error branch (`anthropic.APIConnectionError` in Python) might not catch the failure. Check the SDK error types for your language to learn what does.